**Decision guide: does the Pigment connector for Claude fit your team?**

Three checks help a team compare its situation with what the Claude marketplace says about the Pigment connector. A connector is an integration that lets Claude work with another product's data.

**1. Where does your data live?** The connector's stated job is to let users analyze business data from their Pigment workspace without leaving Claude. It is relevant to a team whose planning data is in Pigment and whose members want to examine that data from within Claude.

**2. Who will use it, and why?** The marketplace listing describes the connector as "Ideal for finance teams, analysts, and planners who need quick insights from their planning data to make informed decisions." A planner who keeps data in Pigment and needs a quick answer before making a decision matches that description, as does an analyst or a member of a finance team in the same position.

**3. What tools will Claude receive?** The connector provides three tools, the named operations that Claude can use through it. They are GetApplications, FindAiMetrics and QueryData. The listing gives the names of these tools without describing each one individually.

A team that is satisfied on all three points can use the "Add to Claude" link on the Pigment listing.